Nothing ever gets saved. That is the complaint from the developer of a food-truck inventory assistant, who added `{"type": "memory_20250818", "name": "memory"}` to the request and expected supplier notes to show up somewhere afterward.

The request entry is step one of two. The memory tool on the Claude API is client-side, meaning Claude asks for file operations and the application performs them. Step two is a handler in the application that implements each memory command, including `view`, `create`, `str_replace` and `insert`, and returns the outcome in a `tool_result` block.

That handler carries a security duty as well. It must check every requested path and refuse any that lies outside `/memories`. This is the defense against path traversal, where a path escapes the intended directory and reaches other files. `/memories` itself is a prefix that the handler maps onto real storage, such as a directory or database keys.